An organization deploying Claude Enterprise has to settle how far one member's setup can travel to colleagues. A packaged workflow (a skill or plugin), a shared workspace (a project), and always-on guidance for Claude (organization instructions) can all have effects that cascade across the organization. The deployment decision that handles these three customization types is called Governance, and it comes third among the five deployment decisions.